To get a verdict on what Claude is about to do with a tool before it happens, a Claude Enterprise organization uses Inference hooks. The tool calls in every response go to the organization's AI security server and don't run until its verdict arrives. New configurations already have this enabled, though nothing is sent until **Enforce verdicts** is on, and prompt checking (**Check prompts and tool calls**) must be on too. The switch is named **Validate tool calls**.